**Q: I really like the `/context` view in Claude Code, the one with the usage grid. Can my Python agent get the same data in code?**

Yes. In the Claude Agent SDK for Python, `ClaudeSDKClient.get_context_usage()` returns a `ContextUsageResponse`, which includes the payload Claude Code renders for the `/context` command in an interactive session. You get token counts such as `totalTokens` and `maxTokens`, and alongside them display fields such as `color` and `gridRows`, which Claude Code uses to draw the `/context` usage grid. `gridRows` is a top-level key, while `color` appears on each entry in `categories`. If you only need the numbers, ignore the display fields.

```python
def show(usage):  # a ContextUsageResponse
    for category in usage["categories"]:
        print(category["name"], category["tokens"])
```